**If I use Claude to draft a skill for the Zoom plugin, which parts does a person still have to check?**

The CONTRIBUTING.md for the partner-built Zoom plugin, kept in the GitHub repository anthropics/knowledge-work-plugins, names four areas of AI-assisted skill contributions that require human review. They are technical accuracy, real-world gotchas, business logic and security practices. The list appears in a table headed "What Requires Human Review," directly after a table of tasks that Claude can help with: research, drafting, code examples, cross-referencing and formatting. Contributors to the Zoom Developer Platform Agent Skills may use Claude or other AI assistants to create or improve skills, but the guide assigns those four areas to a human reviewer.